**Is "the page should be fast and intuitive" OK as an acceptance criterion?**

No, at least not under the guidance of the write-spec skill in Anthropic's product-management plugin, which writes feature specs and product requirements documents (PRDs). The skill names three ambiguous words to avoid in acceptance criteria: "fast", "user-friendly" and "intuitive". Your sentence uses two of them.

The fix it gives is to define what these words mean concretely. If "fast" matters for the feature, the criterion should say what counts as fast, and the same goes for "intuitive". The skill also wants each criterion to be independently testable, and an undefined adjective gives a tester nothing definite to check.